People who work in the **Code** tab of the Claude Desktop app can use a provider that authenticates with AWS, controls access with IAM, and bills through AWS Marketplace while Anthropic operates the API. Getting there means deploying Claude Desktop on 3P with that provider, which is Claude Platform on AWS. The setup instructions for the desktop app are in a dedicated guide, "Deploy Claude Desktop on 3P with Claude Platform on AWS".